# Boundary Cases: Validating `budgetTokens` for Pre-4.6 Claude Models in Java

Claude models older than 4.6 enable thinking, the reasoning that precedes an answer, through a fixed token budget. In the Claude API Java SDK the call is `.thinking(ThinkingConfigEnabled.builder().budgetTokens(N).build())`. Two limits apply to N: its minimum is 1024, and it has to stay strictly below the request's `maxTokens`.

A small guard captures both:

```java
static boolean budgetIsValid(long budget, long maxTokens) {
    return budget >= 1024 && budget < maxTokens;
}
```

| Budget | `maxTokens` | Valid? | Reason |
|---|---|---|---|
| 1023 | 16000 | No | One below the minimum |
| 1024 | 16000 | Yes | The minimum itself is allowed |
| 15999 | 16000 | Yes | Still smaller than `maxTokens` |
| 16000 | 16000 | No | Equal is not smaller |
| 1024 | 1024 | No | `maxTokens` must exceed the budget |

The guard checks numbers only, so the model needs its own check. A budget that passes every row above still draws a 400 from Fable / Mythos 5/5.1/5.2, Opus 4.7+ and Sonnet 5+, where the option has been removed. On Opus 4.6 and Sonnet 4.6 it is deprecated.

For Fable / Mythos 5/5.1/5.2, Opus 4.6+ and Sonnet 4.6+, the code should take a different branch and send adaptive thinking, the recommended mode for Claude 4.6+ models. No number is needed there, because Claude determines dynamically when to think and how much:

```java
import com.anthropic.models.messages.ThinkingConfigAdaptive;

.thinking(ThinkingConfigAdaptive.builder().build())
```

The `MessageCreateParams` builder accepts that object directly, with no union type wrapped around it.